**Setting language, assets and HD video for a Zoom Video SDK web client**

HD video in a web Zoom Video SDK app calls for the option `webrtc: true`, according to a comment in the Session Join Pattern of the Zoom plugin for Claude; the example leaves that line switched off and sets only `patchJsMedia: true`. Alongside the options, the app picks a language (`'en-US'` in the example) and a dependent assets value, which can be `'Global'`, `'CDN'`, `'CN'` or a custom path. These three settings are the arguments, in the order language, assets, options, of the awaited method `client.init()`.

```javascript
await client.init('en-US', 'Global', { patchJsMedia: true });
```